**Tools in your AWS account or on your own machine**

A developer sees that an agent's built-in tools are meant to run either on their own machine or inside their AWS account, and wonders where the setup steps are. The steps are in AWS's documentation. This arrangement applies on the platform where AWS, not Anthropic, operates Claude Managed Agents (beta). That platform is Amazon Bedrock, which is distinct from Claude Platform on AWS.